**Any precautions before relying on Claude's live translation in a real conversation?**

Anthropic gives two pieces of advice for live translation, the beta feature announced on December 17, 2026 in which Claude translates out loud between two people who speak different languages and share one phone. The first is to let the other person know that Claude is doing the translating. The second is to double-check anything important, and Anthropic's stated reason is that it can make mistakes. As an example, if the two of you agree on a meeting time or an address through the translation, confirm that detail before acting on it.